The fields `token`, `access_token`, `refresh_token`, `client_secret` and `secret_value` carry the actual secret values of vault credentials in Claude Managed Agents (beta). A vault is the collection of third-party credentials associated with an end user. All five fields are treated as sensitive and write-only: you supply them to the API, and no API response ever returns them.